Asset tagging and dashboard creation are two routine operations that a Claude Marketplace listing says can be finished in seconds. They illustrate the listing's wider claim, that friction-heavy manual work is eliminated and manual tasks are completed at machine speed. The Claude-powered exposure management product that the listing credits with this is Tenable Hexa AI.